### `max_uses` on Managed Agents web tools

*I assumed the Claude Managed Agents `web_search` and `web_fetch` tools were the Messages API server tools under another roof. I can't find where `max_uses` goes. What am I missing?*

There is nowhere to put it. The Managed Agents versions of `web_search` and `web_fetch` have no `max_uses` setting, and they also lack `citations` and `cache_control`. Remove all three when you port a configuration from the Messages API web search and web fetch server tools.

Two more differences affect the domain filters, even though `allowed_domains` and `blocked_domains` keep their names. Each list is capped at 64 entries, so a longer one needs trimming. A `web_fetch` domain also cannot carry a path, so an entry like `example.com/blog` must become a plain hostname such as `example.com`.